**We're thinking about lookalike audiences for ads. If no law strictly mandates an assessment, what would the claude-for-legal privacy triage say?**

It would escalate to PIA REQUIRED, meaning a privacy impact assessment is needed. The use-case-triage skill in Anthropic's privacy-legal plugin lists "strong indicators" that call for an assessment even when one isn't necessarily mandatory. They are new technology or novel use of existing technology, children's data, combining datasets that weren't collected together, data that could enable discrimination, processing users would not expect, and lookalike audiences, cross-context behavioral advertising or other tracking-based ad-tech. One or more indicators with no researched mandatory trigger yields PIA REQUIRED rather than DPIA MANDATORY (a regime-mandated data protection impact assessment), and Claude flags this in the output.